Last year an expired certificate took down an internal tool at a ski-resort booking company, because the reminder lived in a departed colleague's calendar. The developer now linking Claude to the resort's lift-status MCP server doesn't want a repeat.

MCP tunnels on Claude Platform, in research preview, can be installed with the Anthropic Helm chart using programmatic access, which removes that chore. The chart's setup component works through this sequence:

1. It exchanges the cluster's projected ServiceAccount token through a Workload Identity Federation rule.
2. It fetches the tunnel token.
3. It generates a CA and a server certificate.
4. It registers the CA with Anthropic.
5. It stores everything in a Kubernetes Secret.

After install, a daily CronJob renews the server certificate as needed, so the developer handles no secrets by hand. The federation rule must be scoped to `workspace:manage_tunnels`.